**The 100-character limit in MCP Registry metadata**

One hundred characters is the most the MCP Registry allows for the text that summarizes a Model Context Protocol (MCP) server. Anything longer is rejected at validation, so the wording should stick to what the server does. "An MCP server for weather information." is an example that fits. The limit applies to the `description` field of `server.json`, the metadata file that the `mcp-publisher` CLI publishes. The Registry is in preview, and breaking changes may occur before general availability.